At a consulting firm, department heads keep asking Felix how Claude consumption divides among their people. He has only organization-wide totals in his Go reporting service and has been estimating the split from headcount.

The user usage report suits this question. In the Anthropic Go SDK it is part of the beta organization analytics, and the method is `client.Beta.Organization.Analytics.UserUsageReport.List`. It takes a `context.Context` and an `anthropic.BetaOrganizationAnalyticsUserUsageReportListParams` value.

```go
// client is the SDK client
// query is an anthropic.BetaOrganizationAnalyticsUserUsageReportListParams
report, err := client.Beta.Organization.Analytics.UserUsageReport.List(ctx, query)
```

The SDK sends GET /v1/organizations/analytics/user_usage_report and returns `*pagination.ReportPageCursor[anthropic.BetaAnalyticsUsageUsersItem]` together with an error. When Felix writes the item type, he has to follow its word order, which differs from the resource name: the resource is `UserUsageReport`, and the item is `BetaAnalyticsUsageUsersItem`.